A deployment update that repeats the current agent ID in `agent` has a real effect in Claude Managed Agents (beta header `managed-agents-2026-04-01`): it moves the scheduled deployment to that agent's latest version. A scheduled deployment is a cron schedule that creates a session of an agent at each firing, and it keeps its agent version even when the agent changes. Without that deployment update, later firings continue on the version the deployment already had.